# Worked example: tracing tag `v1.0.0` through an MCP Registry publishing workflow

Suppose a Model Context Protocol (MCP) server repository uses the example GitHub Actions workflow for the MCP Registry (currently in preview), with the optional version step enabled. A maintainer pushes the tag `v1.0.0`.

**Trigger.** The tag matches `on: push: tags: ["v*"]`, so the job starts on `ubuntu-latest`.

**Tool download.** After the underlying package is released, the job works out which build of `mcp-publisher`, the registry's command-line publishing tool, to fetch:

```bash
os="$(uname -s | tr '[:upper:]' '[:lower:]')"
arch="$(uname -m | sed 's/x86_64/amd64/;s/aarch64/arm64/')"
archive="mcp-publisher_${os}_${arch}.tar.gz"
```

Where `uname -s` prints `Linux` and `uname -m` prints `x86_64`, the name is `mcp-publisher_linux_amd64.tar.gz`; `aarch64` would yield `arm64` instead. That archive and its Sigstore bundle, `$archive.sigstore.json`, both come from `https://github.com/modelcontextprotocol/registry/releases/download/${MCP_PUBLISHER_VERSION}`. This variable names the tool's release and is unrelated to the server's own tag.

**Version step.** Once the archive is verified and extracted and the login has run, the optional step copies the tag into `server.json`:

```yaml
      - name: Set version in server.json
        run: |
          VERSION=${GITHUB_REF#refs/tags/v}
          jq --arg v "$VERSION" '.version = $v' server.json > server.tmp && mv server.tmp server.json
```

Removing the prefix `refs/tags/v` from `refs/tags/v1.0.0` leaves `1.0.0`, without the leading `v`. `jq` writes that value to the `version` field by way of `server.tmp`.

**Publication.** The last step, `./mcp-publisher publish`, publishes the server to the MCP Registry.